**Question: Is "default" one fixed backup model?**

I read `fallbacks: "default"` as "always retry on the same standard model". If that's wrong, what are my options for refused Claude Opus 5.6 requests?

**Answer:** It isn't a fixed model. With `fallbacks: "default"`, server-side fallback (in beta on the platforms that support it) picks the retry model according to the refusal's category, and some categories have no model to fall back to. You have two alternatives: name your own fallback models, or write the retry in your own code. For a retry you write yourself, fallback credit applies to Claude Opus 5.5, Claude Opus 5, and Claude Opus 4.8. Fallback credit is in beta as well.